**Which files do I write to define a Claude Managed Agents setup for `ant apply`? Quick list, please.**

There are three kinds:

- `agents/<name>.md` defines the agent. Its YAML frontmatter holds `name`, `model`, `tools`, `mcp_servers` and `skills`, and its Markdown body is the system prompt.
- `environments/<name>.yaml` defines the environment, the sandbox in which the agent's tools execute.
- `deployments/<name>.md` is written only for an agent that runs on a schedule.

The environment file has one exception. If you are reusing an environment that already exists, don't write the file, because applying it would create a second environment. Leave it out of the `ant apply` command and use the existing `env_...` ID wherever an environment is named, such as your runtime code or the deployment file's `environment_id`.